**Getting more from Claude on detailed images**

In a dense chart or a busy screenshot, the information that matters may occupy a small area. Testing has found steady gains on image evaluations whenever Claude can home in on the regions that are relevant, which adds to the already improved vision of Claude Opus 4.5 and Claude Opus 4.6. Developers grant this ability by providing either an agent skill or a crop tool, and Anthropic's recipe for the latter is at https://platform.claude.com/cookbook/multimodal-crop-tool.